An engineer writing custom video effects for a virtual concert app has a brightness value and two color values for each pixel and needs the arithmetic that turns them into red, green and blue. The Zoom Video SDK raw capture example in the partner-built Zoom plugin (anthropics/knowledge-work-plugins) uses the ITU-R BT.601 conversion in integer math. It first offsets the inputs as C = Y − 16, D = U − 128 and E = V − 128, then computes each channel with a right shift by 8, and clamps every result to [0, 255] before storing it as an `unsigned char`:

```cpp
int C = Y - 16;
int D = U - 128;
int E = V - 128;
int R = (298 * C + 409 * E + 128) >> 8;
int G = (298 * C - 100 * D - 208 * E + 128) >> 8;
int B = (298 * C + 516 * D + 128) >> 8;
R = (R < 0) ? 0 : (R > 255) ? 255 : R;
G = (G < 0) ? 0 : (G > 255) ? 255 : G;
B = (B < 0) ? 0 : (B > 255) ? 255 : B;
```